An insurance-quote explainer already runs its backend on Amazon Bedrock, and a new hire is asked to wire in Claude Sonnet 4.6. She is unsure which Bedrock endpoint to target and whether the model name she knows from the Claude API carries over.

On Amazon Bedrock, Claude Sonnet 4.6 is served on the `bedrock-runtime` endpoint, which provides the InvokeModel and Converse APIs. Calls to this model go through those APIs, and they identify it with a Bedrock-style model ID:

```text
Endpoint:  bedrock-runtime
APIs:      InvokeModel, Converse
Model ID:  global.anthropic.claude-sonnet-4-6
```

The shorter `claude-sonnet-4-6` is the ID on the Claude API and on Claude Platform on AWS, so she does not copy it into the Bedrock configuration. Claude Sonnet 4.6 is a legacy model that is still available; Claude Sonnet 5.6 is the current Sonnet model.